A host-side custom tool in Claude Managed Agents is a tool whose authenticated call runs in the developer's own process. It is the alternative to a vault `environment_variable` credential, which shows the agent a placeholder and substitutes the secret at egress. The custom tool fits four cases: self-hosted sandboxes, where env-var credentials are not yet supported; clients whose local format validation rejects the placeholder; secrets that must never leave your infrastructure; and calls that need host-side binaries.